**Provisioning and seat checks for a Claude Code developer**

An organization's provisioning mode dictates how a developer has to be added, and the developer also needs an available seat. SCIM provisioning and seat assignment are configured at the Claude account level. An administrator should verify both the method of adding the person and the seat availability whenever a Claude Code developer sees "You haven't been added to your organization yet."